`A plugin from your organization runs without its hooks on <host>`, followed by the reason, is a message that a Claude Desktop SSH remote session shows when a plugin's hooks stay on the device. Another is `A plugin from your organization has hooks that can’t be sent over SSH, so it runs without them on <host>.` In some cases the message appears only the first time on a host. Its absence doesn't prove that hooks run: none appears, for example, where `allowManagedHooksOnly` or `disableAllHooks` on the device also stops plugin hooks in local sessions.